What `anthropic-user-profile-id` controls in Linked billing (Claude Platform OAuth, beta) is usage attribution. A Claude API request that carries the header counts in the usage of the named user profile, and that holds whether the customer pays or you, the operator, pay. You don't have to set the header by hand with an SDK, which sends it from its user profile parameter (`user_profile_id` in Python). Authentication is a separate matter: each request for the customer is sent as your operator service account.